When code in a `limited` Claude Managed Agents sandbox gets a 400 or 403 sandbox-restriction error from a Claude API call, permitting more hostnames will not clear it. The rejection originates in the Claude API. That rules out editing `allowed_hosts` as a fix, under any of its SDK spellings: `AllowedHosts` in C# and Go, or `allowedHosts` in Java and PHP. What works is making the call from outside the sandbox. This applies to the Managed Agents beta, enabled by the header `managed-agents-2026-04-01`.